**What safeguards are built into Anthropic's Commercial Counsel plugin?**

The README for the Commercial Counsel plugin in the claude-for-legal repository describes three guardrails.

First, citations are tagged by where they came from, so a user can tell which ones came from a research tool and which ones still need checking. Second, privilege markers are applied conservatively, with the stated aim that nothing waives by accident. Third, consequential actions such as filing, sending and executing are gated behind explicit confirmation.

These guardrails support the plugin's position that each output is a draft for attorney review and not a legal conclusion.